**`managed-settings.json` and the Claude apps gateway**

`managed-settings.json` is the file an administrator deploys to connect the Claude Code CLI to a Claude apps gateway, the organization-run service that handles developer sign-in and routes inference. The file goes on every device, and it typically gets there through the organization's MDM (mobile device management) platform. It carries the login keys that name the gateway. Where settings arrive through Group Policy on Windows or a configuration profile on macOS, Claude Code ignores most keys in this file by default, so the same keys belong in that policy or profile too.